**Three angles sent, three angles used**

Three uploaded product angles should become three reference images in a QuickDesign generation, each attached with its own `--reference-image` flag. To make that happen, Claude is told to review the user's uploads first and write the prompt afterward. The instruction comes from the QuickDesign skill in anthropics/claude-plugins-community, which covers nano-banana-2 and Seedance 2.0 R2V (reference-to-video) and lists using only one of the supplied photos, a single-image edit, among its common mistakes.